**Retiring the folder of one-off update scripts**

At a bike-share operator, the maintenance-report assistant gets changed through throwaway Python scripts that whoever is on duty writes and runs. After six months, nobody can say which script produced the current configuration.

The recommended practice for Claude Managed Agents is to define agents and environments as version-controlled files and sync them with the CLI command `ant apply`. Responsibilities then divide in two:

- **Control plane:** creating and updating agents and environments. The CLI owns this.
- **Data plane:** running sessions with the stored agent ID. Application code owns this.

For the operator, an edit to the assistant becomes a change to a file in the repository followed by `ant apply`, while the Python service only calls `client.beta.sessions.create` with the ID it has saved. Creating agents in code remains possible when provisioning must be programmatic, but in production that call belongs in setup, outside the request path.